Two people share an office. One runs a landscaping company, and the other is the accountant who keeps the books for several small firms. Both have heard that their link between Claude and their accounting software is going away, and they wonder whether they should switch to the same replacement.

The listing for "[Retiring] Intuit QuickBooks" points them in different directions. The landscaper, as a regular user who wants to keep using QuickBooks in Claude, should connect the connector named "Intuit QuickBooks". The accountant should connect "Intuit Accountant Suite [Beta]".

Switching is needed because the old connector is retiring: it will leave the directory on Dec 22, 2026, and will stop working in January 2027.